**Why Claude in Chrome stops on certain websites**

Some websites are treated differently by Claude in Chrome, available on paid plans: there, every action needs your approval. After you navigate to such a site, Claude asks permission before it accesses the page or does anything on it. You see the request where you are working, whether that is Claude Code, Claude Cowork, or the extension side panel, and it is labeled "New permissions required."